Does changing `top_k` affect whether generated text is marked as AI-generated? For Claude Sonnet 4.6, the November 3, 2026 release notes said it might: a non-default `top_k`, `top_p`, or `temperature` could leave that model's text unmarked. The mark in question was Anthropic's text watermark, reported that day for Claude Mythos 5, Claude Opus 4.7, and Claude Sonnet 4.6 on the platforms that "How Claude marks AI-generated content" lists.